A product designer at a language school has mockups for a fully branded video classroom, and he wants the engineers to build that look from day one. The engineers point out that students still cannot reliably get into a lesson.

The Zoom plugin for Claude takes the engineers' side in its Meeting SDK Web 5-Minute Preflight Runbook, a checklist for Zoom Meeting SDK integrations on the Web. Its advice reads: "Choose default/full UI first, then move to custom UI after stable join/start." Join/start refers to joining or starting a meeting or webinar.

In practice the team embeds the meeting with the default, full interface and works on it until joining and starting are stable. The branded interface from the mockups comes after that point. The runbook places this choice in its first step, confirming the integration surface.